`InetSocketAddress` carries the hostname and port when a proxy is configured in code for the Anthropic Java SDK. It is wrapped in a `Proxy`, which goes to the client builder's `proxy()` method.

```java
import com.anthropic.client.AnthropicClient;
import com.anthropic.client.okhttp.AnthropicOkHttpClient;
import java.net.InetSocketAddress;
import java.net.Proxy;

AnthropicClient client = AnthropicOkHttpClient.builder()
    .fromEnv()
    .proxy(new Proxy(Proxy.Type.HTTP, new InetSocketAddress("proxy.example.com", 8080)))
    .build();
```

Both classes come from `java.net`. Despite its name, `Proxy.Type.HTTP` carries HTTPS requests too. If the proxy needs a password, add a `proxyAuthenticator()` call on the same builder.